Transparency log verification, a beta capability, is how an organization checks that its Access Transparency record has not been altered. The log is append-only and signed, and it holds the events recorded after its creation, which include human views of covered content by Anthropic personnel. It offers inclusion proofs and consistency proofs. The organization checks those proofs on its own infrastructure, independently of Anthropic's serving systems.